**So my plan for Claude Managed Agents was to start sessions uncapped, watch them for a bit, and attach a spending limit to any that run long. Would that work?**

That plan runs into a restriction: a session's `budget`, the hard dollar cap on its list-priced spend, can only be introduced at creation. A session update (`client.beta.sessions.update` in the Python and TypeScript SDKs) can change an existing budget or remove it, but it can never add one.

Reverse the order. Give every session a generous cap when you create it, then lower it by update for the ones you want to rein in. The amount is in cents, so this cap is $100:

```json
{
  "budget": {
    "type": "limit",
    "max_list_cost": { "amount": "10000", "currency": "USD" }
  }
}
```

Managed Agents is a beta API.